Is this name already taken in its category? Who owns this mark, and how often does that owner oppose other applications? Why was an application refused? How many applications were filed in a given year, and which filers lead a particular class? A user can ask Claude each of these trademark questions with the GleanMark plugin, which draws on live USPTO records and appears in the Claude marketplace.